**Q: Claude doesn't know the details of our internal product catalog. If I let it think more, will it get those questions right?**

No. Thinking in the Claude API is the work Claude does before answering, and it supplies no facts that Claude lacks. If Claude has never been given your catalog details, extra reasoning won't produce them. This is one reason thinking doesn't improve every answer. Its benefit is greatest where the result depends on steps, such as math, coding, analysis, and agent work, while a lookup gains little. So separate the two problems. A question that needs careful reasoning is a fit for thinking, but a question that fails because information is missing is not fixed by it.